# Decision guide: should this job go to Claude Cowork?

Claude Cowork lets Claude carry out tasks autonomously across files, apps and connectors. Some jobs fit it only in part, and some don't fit. Four questions sort them.

**Is it a regulated workflow that needs an audit trail?**
If so, Cowork isn't the right tool. Its activity doesn't appear in audit logs or in data exports. The Compliance API does return transcripts of Cowork sessions, but only for Claude Enterprise organizations.

**Does it involve highly sensitive personal data?**
Check where the data sits relative to the boundary that your IT team has explicitly approved. Highly sensitive personal data outside that boundary should stay out of Cowork.

**Would you let a smart, quick colleague do it unsupervised?**
When the answer is no, Cowork shouldn't carry out the final action. Typical cases are:

- sending a legal document to a counterparty
- posting a public announcement
- pushing a customer-facing change

Claude can prepare the document, the announcement or the change. You are the one who ships it.

**Will it run on a schedule?**
Scheduled tasks execute while you aren't watching. They are usable, with a condition at the start: prompt the task to write drafts for your review and not to send anything for you, until you're confident that it runs as you need.

| Situation | What to do |
|---|---|
| Regulated, audit trail needed | Don't use Cowork |
| Highly sensitive personal data outside the IT-approved boundary | Don't use Cowork |
| Action you wouldn't leave to an unsupervised colleague | Claude prepares, you ship |
| New scheduled task | Drafts only at first |